**Checklist: before you write any code against the Claude Code Analytics API**

The Claude Code Analytics API, which reports daily Claude Code usage metrics, belongs to the Admin API. Its account and credential rules are therefore those of the Admin API. Settle these three items first.

**1. Confirm that the account qualifies.**
- A company with a Claude Console organization can use the Admin API with that organization.
- An individual Claude Console account can't create an Admin API key. Its owner must first set up an organization on the Organization settings page, `platform.claude.com/settings/organization`.
- An organization on the claude.ai Team plan has no access to the Admin API.

**2. Pick a credential that covers the whole organization.**

| Credential | Works? |
| --- | --- |
| Console Admin API key | Yes |
| Access token with the `org:admin` scope | Yes |
| Personal key scoped to the organization | Yes, with the permissions of its user |
| Service account key scoped to the organization | Yes, with the permissions of its service account |
| Workspace key, or any other key scoped to a single workspace | No |

A personal or service account key carries only what its user or service account is allowed to do, so check those permissions along with the key's scope.

**3. Choose a User-Agent value.**
If you are building an integration, decide how it will identify itself and send that as the User-Agent header. Anthropic uses the header to understand usage patterns. The form to follow is a name, a version and a URL:

```text
User-Agent: YourApp/1.0.0 (https://example.com)
```